**After compacting, my next request came back 400 saying a block is bound to a different conversation. Which block, and what would success have looked like?**

With `thinking.block_binding.prefix_mismatch_behavior` set to `"error"` (beta header `thinking-binding-controls-2026-08-01`), that 400 from the Claude API means a thinking block failed the prefix check, the comparison that models with preserved thinking make between a block and the conversation that produced it. Look at the beginning of the error message: it starts with the path of the first block that failed.

Success has two parts. The status is 200, and the response's `input_transformations` array is empty. Together they mean no thinking block failed the check or was dropped, so the thinking in the turns you kept after compaction held.